# Questions and answers on PagerDuty alert events

These answers draw on `references/api.md`, the endpoint reference of the pagerduty-api skill in the pagerduty plugin of Anthropic's claude-tag-plugins repository. They concern `POST /v2/enqueue`, the PagerDuty Events API v2 endpoint for alerts.

**How does PagerDuty know that several events belong together?**
The body has a `dedup_key` field for this. The key is unique per incident, and events that arrive with the same key are grouped.

**Does every event need a full description?**
No. An event whose `event_action` is `acknowledge` or `resolve` requires just three fields: `routing_key`, which is the integration key, plus `event_action` and `dedup_key`.

**Can an event point responders to a runbook or a picture?**
Yes. Alongside `routing_key`, `event_action`, `dedup_key` and `payload`, the body can hold `links` and `images` arrays, as well as `client` and `client_url`. A link object has `href` and `text`, while an image object has `src`, `href` and `alt`. This fragment shows those fields:

```json
"images": [{"src": "https://...", "href": "https://...", "alt": "..."}],
"links": [{"href": "https://...", "text": "Runbook"}],
"client": "My Monitoring System",
"client_url": "https://..."
```

**Where are rate limits and error formats explained?**
The endpoint reference does not cover them itself and directs readers to the skill's SKILL.md. Rate limits, the error envelope, and pagination with its offset caps are documented there. The same file handles the `From:` header on mutations, the `{"id","type":"<x>_reference"}` body wrappers, and bracket array params with curl `-g`.